**Claude in GitLab's sales, marketing and documentation work**

Claude supported three writing-heavy workflows at GitLab, according to Anthropic's Claude Enterprise case study. The sales team used it to quickly generate and customize responses to RFPs (requests for proposals). The marketing team used it to generate and translate content. Technical writers used it to rewrite and improve documentation, so that the documentation was consistent and clear.